# Decision guide: which Compliance API activity answers the question?

The Compliance API's activity feed, `GET /v1/compliance/activities`, labels each record with a `type`. Start from the question and pick the matching record.

**Was a sign-in or sign-up attempt blocked by an anti-abuse check?** Use `abuse_decision_received`, recorded when an external anti-abuse service reports a consequential decision about such an attempt. A `decision` of `"blocked"` is one possible value and `"unspecified"` is the other. To correlate the record with that service's session, use the opaque `abuse_session_id`, which can be missing or null.

**Did someone delete their own account?** Use `account_deleted`, which covers user-initiated, self-service deletion. Its fields are limited to `type`, `actor`, `id`, `created_at`, `organization_id` and `organization_uuid`.

**Is a member's personal Claude account being moved into the organization?** Three types cover the stages:

- `account_migration_started` marks the beginning, as conversations, projects, files and other data move out of the personal account.
- `account_migration_completed` confirms the data now belongs to the organization.
- `account_migration_failed` reports a migration that did not complete.

**Which admin API keys were created?** Use `admin_api_key_created` and read `admin_api_key_id` for the tagged ID of each new key.

**Did the action come from an attested mobile device?** That answer is in the record's `actor` object, not in its activity `type`. An actor of type `attested_device_actor` is a mobile device authenticated via Apple App Attest. It is described by `external_client_id` and `kid_hash`, and its `ip_address` and `user_agent` may be absent or null.